**If I declare the wait tool but never actually return a running result, does the request escape the HIPAA exclusion for async tools?**

No. Async tools let your application answer a slow tool call on the Messages API right away and deliver the outcome later, and the feature is not eligible for HIPAA. The exclusion applies to `/v1/messages` requests that include the wait tool or `tool_result` blocks with `status: "running"`. Either one is enough, so declaring the wait tool (the tool Claude calls when it has nothing to do until a result arrives) already puts the request under these terms. A developer who needs HIPAA eligibility can't rely on async tools. Zero data retention is a separate status, and async tools are eligible for it with restrictions.